**Q: I assume the basic auto-review prompt for Claude Code Action is only about style and code quality, so security needs a separate workflow?**

That assumption is mistaken, because security is already one of the prompt's four focus areas. The basic example in the Claude Code Action solutions guide words it this way:

```
Please review this pull request with a focus on:
- Code quality and best practices
- Potential bugs or issues
- Security implications
- Performance considerations

Note: The PR branch is already checked out in the current working directory.
```

Besides code quality and best practices, Claude is asked to look at potential bugs, security implications and performance. The closing note tells it that the pull request's branch is already checked out in the current working directory. The guide does list a separate solution for security-focused PR reviews as well.